Sofia leads operations at a growing software company and wants an agent to restructure next year's hiring budget, a job that touches finance, recruiting and several spreadsheets. Many steps depend on one another, and three managers want a say in the approach.

A complex task like this suits plan mode in the Claude Agent SDK, set with `permission_mode="plan"`, where the agent outlines a detailed plan and takes no actions. Planning up front reduces errors, makes review possible and improves coordination, which is what Sofia's managers need. Once planning is finished, the agent also has a thread to follow throughout execution.

Her developer should expect one wrinkle in headless use, reported in the Claude Cookbook on September 12, 2025: the agent tried calling the interactive-only `ExitPlanMode()` tool, and a follow-up query with `continue_conversation=True` let it execute its plan.